**MCP extension lifecycle: the path between stages**

The lifecycle of a Model Context Protocol (MCP) extension begins at the Experimental stage. The extension must then pass through Beta, unless the Core Maintainers waive that requirement by a recorded vote. Two routes lead out of Beta: the extension becomes Stable, or a Standards Track SEP (a SEP is a numbered MCP proposal) promotes it into the core specification. An extension that is already Stable can also be promoted to core later.